Model Update is the phase of a grades 3–5 science lesson, in Anthropic's `k12-lesson-plan-creation` skill, where students add to or revise their model to incorporate the day's new understanding. The skill's science reference requires these models to be mechanistic, meaning they show how and why and do not just label what. It states the limit directly: "A labeled diagram that could have been drawn before the lesson is not a model revision."